**Can a follow-up question ride along with the tool output?**

Imagine that Claude Sonnet 5's code is suspended in a code execution container, waiting on `query_database`, and the end user has just typed another question. The client can't place that question in a `text` block beside the query output. While calls made from code are pending, the user message that returns their output has room for one block type only, which is `tool_result`. This limit belongs to programmatic tool calling on the Claude API, which runs on code execution tool version `code_execution_20260120` or later.